`claudeCode.claudeProcessWrapper`, when set in the Claude Code VS Code extension, shortens the list of places that decide a new conversation's permission mode. Two of them stop applying: `permissions.defaultMode` from managed settings or `~/.claude/settings.json`, and the built-in default for your plan, provider, and organization settings. Conversations then start in Manual, the mode whose config value is `default`, unless `claudeCode.initialPermissionMode` or the mode last picked in the mode indicator (Manual, Accept edits, or Auto) sets one.